Federating Idira Secure Workload Access (SWA), the SPIFFE implementation in Idira Secrets Manager, to the Claude API has prerequisites on both sides. In SWA, you need a trust domain with a node group that assigns the workload a SPIFFE ID, and the SWA Agent must be running on the workload's host. In the Claude Console, you need permission to create service accounts, federation issuers and federation rules.